A campground group's nightly rate-sheet agent occasionally stops to ask permission for a tool call. Its developer built a handler that gets notified when a run goes idle, yet some runs still hang without any notification.

Scheduled sessions on Claude Managed Agents are not streamed by anyone, so a call paused with `evaluated_permission: ask` has to be caught by other code. Two mechanisms are used together:

1. A `session.status_idled` webhook handler, whose URL the user registers in Console. It lists the session's events and answers each paused call with `user.tool_confirmation`.
2. A timer that lists the events of sessions in the `running` state and answers each paused call once.

The campground's gap is the timer. When async tools are enabled (the deployment's `async_tools` setting), the idle webhook might not come. In both places, the answer is a denial unless the user has given a rule.